Three things come out of the baseline run in a measured latency search, the staged comparison of latency changes to a Claude API workload on an eval. The run, which is the current setup alone executed twice over the same tasks, measures the noise in seconds and in quality. It also supplies data for the plan's price estimates. Its third use is the eval check, and that check comes before every search.